**Our associates spend days reading statutes and commentary before anyone gets to think about strategy. What could Claude take off their plate?**

Claude can take on much of that reading. It can quickly analyze large volumes of case law, statutes and legal commentary. From that material it can identify relevant precedents, extract key legal principles and summarize complex legal arguments. The effect is a significantly faster research process, which lets legal professionals focus on higher-level analysis and strategy development, the work your associates are currently waiting to reach. Wanting to streamline and expedite legal research is one of the key indicators that Claude is a fit for a legal summarization project.